### Three permission outcomes, three different client moves

**Asked:** Our ops bot has a `restart_service` custom tool on Claude Managed Agents (TypeScript SDK, `client.beta.sessions`). How does the client learn whether a given call is cleared to run?

**Answered:** Read `evaluated_permission` on the `agent.custom_tool_use` event, which the session emits when the agent calls a tool that your code implements. With `"allow"`, execute the tool and send a `user.custom_tool_result`. With `"ask"`, get a decision, send it as a `user.tool_confirmation`, and execute the tool only when the decision was approval. A denied call needs nothing from you: the server answers it, so your client neither runs the tool nor sends an event. Permission policies on custom tools first shipped in `@anthropic-ai/sdk` 1.19.0.